**I'm new to this. Can Claude's bash tool handle a job with several steps, like installing a package, writing a script and then running it? Or is it one command and done?**

It can handle several steps. With the Claude API's bash tool, Claude requests one command, your application runs it and returns the output, and Claude can then request the next one. Suppose a user asks Claude to install the requests library, write a Python script that fetches a joke from an API, and run it. An example sequence has three tool calls:

1. `pip install requests`
2. A heredoc (inline text fed to a command) starting with `cat > fetch_joke.py << 'EOF'`, which writes the script
3. `python fetch_joke.py`

The chain works because your application runs all three in one persistent session that maintains state, so the file from step 2 is available in step 3.